**`This edit changes the frontmatter of a protected file`**

This message appears in Claude Code's auto mode when an edit fails because it touches a protected file's frontmatter, the metadata block at the top of the file. If the edit keeps failing, open the protected file and change its frontmatter yourself. The same recovery applies in the CLI, the Desktop app and cloud sessions.